**Network rule entries in the Anthropic Sandbox Runtime (srt)**

An entry in srt's network request-rule lists, such as `network.allowRead`, `allowWrite` or `denyWrite`, is a host written as in `allowedDomains`, optionally followed by a path using the filesystem's globs. srt compares the path decoded, in any letter case and without the query. In the ask and deny lists, a host takes `*` anywhere (`*-upload.example.com`) and a path `*` also matches `/`, since a segment can hold `%2F`. Entries cover what is under them, except that a glob in an allow list or in `unless` matches exactly.

```json
"allowWrite": ["git.example.com"],
"denyWrite": ["git.example.com/admin"]
```